Developers who want Claude's help building cybersecurity applications on the CrowdStrike Falcon platform can find a plugin for that work in the Claude plugin marketplace on claude.com. Its development skills span seven areas: debugging workflows, security patterns, API integration, workflows, functions, collections and UI development. The plugin's name is CrowdStrike Falcon Foundry.